Sampling feedback entries, analyzing entry text, classifying entries and querying feedback data are the four actions spelled out by the tool names `sample_feedback_entries`, `analyze_entry_text`, `classify_feedback_entries` and `query_feedback_data`. These tools belong to Unwrap, a plugin that the Claude marketplace lists under the line "Search and analyze customer feedback".